While writing the plumbing between an AI client and a factory-scheduling server, Wen draws four boxes for each side: ask, answer, announce, and listen. She starts adding a queue so that the server can put its own questions to the client and wait for replies.

Under the Model Context Protocol (MCP), revision 2026-07-28, that queue has no traffic to carry. A transport binding, the layer that frames and delivers messages, MUST deliver client-sent requests and notifications to the server. It MUST also deliver server-sent responses and notifications to the client. No other message direction exists: servers do not initiate JSON-RPC requests, and clients do not send JSON-RPC responses.

Wen keeps four paths: client requests, client notifications, server responses, and server notifications. Server-initiated requests were allowed in earlier protocol revisions, so they matter only when interoperating with those revisions.